**Briefing for a legal team: the CoCounsel Legal plugin for Claude**

**What it is.** Anthropic's claude-for-legal repository on GitHub carries CoCounsel Legal as an external plugin, at the path `external_plugins/cocounsel-legal`. Through it, Westlaw Deep Research becomes available in Claude.

**Who it is for.** The plugin serves CoCounsel Legal subscribers.

**How wide one run can be.** Up to three U.S. jurisdictions can be asked about in a single research run. A comparison that spans four or more jurisdictions falls outside what the plugin is meant to do.

**Work to route elsewhere.** The plugin produces cited research reports, and several everyday requests are not among its intended uses. It is not for drafting legal documents, forms or templates. It is not for commands to execute a task, and the plugin's README gives "Send me an email about X case" as an example of such a command. General legal definitions that don't require current authority are also on the list of things not to bring to it.

**Where to get help.** The connector's documentation is published at https://legal-mcp.thomsonreuters.com/docs/connector-guide. Support requests go by email to cocounselsupport@tr.com.

**Review.** According to the repository's main README, every output from its plugins is a draft for attorney review and is not legal advice.